**Replacing plain lists with thread-safe containers**

A Python scraper can address unsynchronized writes by changing the type of its containers. After `from queue import Queue`, the attributes `self.results` and `self.failed_urls` are each set to `Queue()`, and `.put()` takes the place of `.append()`. Because `scrape_urls()` still returns a list, it ends with a conversion:

```python
self.results.put(result)
# after the executor block
return list(self.results.queue)
```

This design is Option 2, "Use Thread-Safe Collections," among three race condition fixes that Claude Sonnet 4.6 (`claude-sonnet-4-6`) suggests in the Claude Cookbook memory tool tutorial published May 22, 2025; Claude ranks Option 3 as best.